**`allowUnsandboxedCommands` and BashTool sandbox mode**

`allowUnsandboxedCommands` is a sandbox setting added in Claude Code 2.0.30. Its purpose is to disable the `dangerouslyDisableSandbox` escape hatch at policy level. The setting came after the sandbox itself: Claude Code 2.0.24 had released a sandbox mode for the BashTool, and that release named two platforms for it, Linux and Mac.